**Q: I'm an accountant. Is the Intuit QuickBooks plugin in the Claude marketplace the one Intuit points me to?**

The listing sends accountants elsewhere. The Intuit QuickBooks page on claude.com, which presents the plugin for QuickBooks Online bookkeeping in Claude, ends its description with this direction: "Accountants: use Intuit Accountant Suite [Beta]. Available in the U.S. only." The product named for accountants is therefore Intuit Accountant Suite, which carries a [Beta] label. The availability note, "Available in the U.S. only," comes immediately after that direction and closes it.